**Do the Fable and Mythos models handle browser use too? A full list would help me set up a model picker.**

They do. These models support the browser use tool, `browser_toolset_20260801`:

- **Fable:** `claude-fable-5-2`, `claude-fable-5-1`, `claude-fable-5`
- **Mythos:** `claude-mythos-5-2`, `claude-mythos-5-1`, `claude-mythos-5`
- **Opus:** `claude-opus-5-6`, `claude-opus-5-5`, `claude-opus-5`, `claude-opus-4-8`
- **Sonnet:** `claude-sonnet-5-6`, `claude-sonnet-5-5`, `claude-sonnet-5`
- **Haiku:** `claude-haiku-5-5`

That makes 14 models across five families. For your picker, note that `claude-haiku-5-5` is the only Haiku model on the list and that `claude-opus-4-8` is the only entry from before the 5 series. With any of them, the browser itself runs in your application.